**Q: I made an output style in Claude Code that my teammates like. Is there a way to distribute it besides passing the file around? Also, what's this `keep-coding-instructions` line I saw in another style?**

Plugins are the distribution route. Claude Code 2.0.41, released on November 14, 2025, added plugin support for sharing and installing output styles, so a style can reach your teammates through a plugin. The line you noticed is a frontmatter option for output styles, meaning that it sits in the style's metadata header. Claude Code 2.0.37 (November 11, 2025) added `keep-coding-instructions`, three days before the plugin support appeared. Both changes came after version 2.0.32 (November 4, 2025) un-deprecated output styles.